**Should I repoint my server at the `_restored` database?**

*The backup for our self-hosted Claude Managed Agents deployment is loaded into `<database>_restored`. I was about to edit the database URL everywhere. Also, is my live data wiped?*

Leave the connection settings alone. The restore swaps names instead: the restored database takes your current database's name, so the settings you already have keep working and now reach the restored data. Your current database isn't deleted by the swap either. It's renamed with an `_upgraded` suffix and stays on disk as `<database>_upgraded` until you delete it, which is why a restore needs disk space for two databases. After the swap, `<database>` holds the backup's contents and `<database>_upgraded` holds what you were running before.